**User Profiles in the Anthropic Python SDK: a timeline**

*2026-10-20.* Two releases shipped this day. Version 1.16.0 of the Anthropic Python SDK made User Profiles generally available. Version 1.17.0 followed with organization webhook endpoints and with user profile enforcement events. A webhook is an HTTP notification sent to an endpoint that the organization registers.

*2026-10-21.* Version 2.1.0 gave user profiles an enforcement status, enforcement actions and a filter.

*2026-11-02.* Version 2.4.0 added `user_profile_id` to External Keys and to Workspaces.

*2026-11-09.* Version 2.7.0 introduced the `user_profile.program_status_updated` webhook event.

*2026-11-17 and 2026-11-23.* The webhook catalog grew further: version 2.10.0 added events for external key failure and recovery, and version 2.13.0 added events for external storage failure and recovery.

*2026-11-20.* Unrelated to profiles but within the same stretch of releases, version 2.12.0 added the `image_dimensions_too_large` error code.

*2026-11-24.* Version 2.14.0 added Google-managed data controls for user profiles, alongside the same controls for Google Cloud projects. It also added support for compliance review cases, notices and items.

*2026-11-30.* Version 2.15.0 added the `user_profile_cleared` error code to workspace updates, and `api_key_requester_unconfirmed` to the Admin API.

Read by purpose, the dates give clear minimums. Enforcement events over webhooks need 1.17.0, enforcement status on the profile itself needs 2.1.0, the `user_profile_id` field on a Workspace needs 2.4.0, and program status notifications need 2.7.0.